Sofia splits real-estate listing jobs across several model calls. One call receives only the instruction "write a warm, family-oriented version", with no word of which house it concerns or what the client asked for.

The Claude Cookbook recipe on the orchestrator-workers pattern (December 19, 2024) gives workers more to go on. After an orchestrator LLM plans the subtasks, each worker LLM in the execution phase receives three things: the original task, its specific subtask type and description, and any additional context provided. Supplying both the original task and the worker's own instructions gives the worker better context.

The recipe's Python code fills the worker's prompt template like this:

```python
worker_input = self._format_prompt(
    self.worker_prompt,
    original_task=task,
    task_type=task_info["type"],
    task_description=task_info["description"],
    **context,
)
```

Sofia would pass the listing request as `task` and the house details in `context`.